**`organizationPluginsUrl` removed**

`organizationPluginsUrl` was a Claude Desktop managed configuration key that installed plugins. Version 4.23118.0 (2026-11-05) removed it as a breaking change. Plugins that the key installed no longer load, and leaving the key set in the configuration does not keep them working. Administrators should use `allowedPluginMarketplaces` in its place.